## Limiting where the model can navigate

To stop a model from opening an address in a browser driven through the Anthropic TypeScript SDK, throw a `ToolError` from a checking function; to let the navigation proceed, return nothing. The function must cope with raw input, because it gets the model's string untouched: leading spaces remain, nothing is normalized, and a missing scheme stays missing. History and refresh moves (`back`, `forward`, `reload`) skip it. This function is the `urlPolicy(ctx, url)` option of the beta `browser_toolset_20260801`, and without it every `navigate` call goes unchecked.

```ts
// MyBrowser is your driver class; myPolicy is your (ctx, url) => void check
const browser = new MyBrowser(backend, { urlPolicy: myPolicy });
```